After cleaning her expression data and her chromatin data separately, a research technician notices that the two objects no longer have the same number of cells. She needs one matched object to pass to the model.

The MultiVI workflow in the scvi-tools skill of Anthropic's bio-research plugin has a step for this moment. MultiVI models RNA and ATAC from the same cells, so after preprocessing the workflow intersects the cell names again to ensure matching cells, then combines the two AnnData objects into a MuData object under the keys `"rna"` and `"atac"`.

```python
common_cells = adata_rna.obs_names.intersection(adata_atac.obs_names)
adata_rna = adata_rna[common_cells].copy()
adata_atac = adata_atac[common_cells].copy()

mdata = md.MuData({
    "rna": adata_rna,
    "atac": adata_atac
})

print(f"Combined multiome: {mdata.n_obs} cells")
```

The alias `md` stands for the `mudata` package. The printed count tells her how many cells the combined object holds.